File creation and code execution in Claude Enterprise are covered as Eligible Services under versions of Anthropic's Business Associate Agreement (BAA) accepted after December 2, 2025. Two things are excluded from that coverage: network access and use of external websites. For the coverage to apply at all, the organization's Primary Owner must have activated HIPAA compliance in the organization settings under "Data and privacy" and accepted the BAA.